**Q: What are the PowerShell commands for clearing out Claude Code's config on Windows? I've done it on a Mac but the paths are different here.**

On Windows, Claude Code's user settings and state sit under your user profile. Remove them in PowerShell:

```powershell
Remove-Item -Path "$env:USERPROFILE\.claude" -Recurse -Force
Remove-Item -Path "$env:USERPROFILE\.claude.json" -Force
```

For project-specific settings, run these from the project directory:

```powershell
Remove-Item -Path ".claude" -Recurse -Force
Remove-Item -Path ".mcp.json" -Force
```

Be sure that you want this, because deleting the configuration files erases all your settings, allowed tools, MCP server configurations, and session history. To remove Claude Code completely, first uninstall the VS Code extension, the JetBrains plugin, and the Desktop app, since any of them recreates the `.claude` directory when it next runs.